**`oidc.issuer`, `oidc.client_id` and `oidc.client_secret` (Claude apps gateway)**

These three fields in `gateway.yaml` connect the Claude apps gateway to an identity provider (IdP) over OpenID Connect (OIDC). `issuer` is the OIDC discovery base, and it must serve discovery at `/.well-known/openid-configuration`. `client_id` comes from your OAuth client registration. Both are always required. `client_secret` comes from the same registration and is required unless `token_endpoint_auth_method` is `private_key_jwt`, in which case you leave it out.

```yaml
oidc:
  issuer: https://idp.example.com
  client_id: <client id>
  client_secret: ${OIDC_CLIENT_SECRET}
```